**The `classify_inline_comments` setting**

`classify_inline_comments` is a setting on Claude Code Action, the GitHub action in `anthropics/claude-code-action`. Giving it the value `'false'` disables the classification of inline comments entirely. Classification is the step that runs after a session and sorts comments created without `confirmed: true`, posting real review comments and filtering test or probe comments.

```yaml
- uses: anthropics/claude-code-action@v1
  with:
    anthropic_api_key: ${{ secrets.ANTHROPIC_API_KEY }}
    classify_inline_comments: 'false'
```